A program manager pastes an entire planning report into Claude, types "thoughts?", and then spends six more messages explaining that she wanted a one-page note for her director about a single chapter. Her weekly allowance is running low by Wednesday.

Claude for Government measures usage by the work each message takes, so tighter requests go further. She can paste only the paragraphs she needs. If she attaches the long file instead, she should tell Claude which section to read.

Her first message should also state what she wants, who it is for and how long it should be. For example: "Read section 4 of the attached report and write a one-page summary for my director." That saves the back and forth.